More of Jane Street's coding problems were solved by Claude Fable 5.1 than by either Fable 5 or Opus 5 in the firm's internal benchmarks, and Fable 5.1 also achieved state of the art on trading intuition. Both assessments appear in Anthropic's case study on the trading firm, and both come from its Head of Quantitative Research, Craig Falls.